**How to prepare the Fusion MCP server for use with Claude**

The Fusion MCP server is the connector behind the Autodesk Fusion plugin in the Claude marketplace. It joins Claude to a running copy of Autodesk Fusion. Three requirements must be met, and the steps below cover them along with the terms that apply.

1. **Install Autodesk Fusion and run it locally.** The server requires Fusion. Anyone who does not have it can download it from https://www.autodesk.com/products/fusion-360/overview. Installation alone is not enough, because Fusion must also be running on the local machine.

2. **Enable the MCP server in Fusion.** The setting is inside Fusion itself, at this path:

   Preferences > General > API > Fusion MCP Server

3. **Install Claude Desktop and configure the port.** Claude Desktop must be installed, and it must be configured with the correct port.

4. **Review the terms.** Use of this connector is subject to the Autodesk Terms of Use, published at https://www.autodesk.com/company/terms-of-use/en/general-terms.

The connection is local-only. The MCP server runs on the user's own machine, and the Autodesk Fusion listing says that this keeps design data private and secure.

A quick check before starting a session is to confirm each requirement in turn: Fusion is open, Fusion MCP Server is enabled under the API preferences, and Claude Desktop has the correct port. Two of these checks are made on the Fusion side, and the third is made on the Claude Desktop side.